**`block.type` and `block.toolset_name`: a two-part check**

`block.type` and `block.toolset_name` together identify a call to Claude Platform's computer use toolset (`computer_toolset_20260801`) among the blocks in `response.content`. The first must equal `"tool_use"` and the second `"computer"`. In Python, the inverse test skips everything else:

```python
for block in response.content:
    if block.type != "tool_use" or block.toolset_name != "computer":
        continue
```

That `continue` is correct only while the computer toolset is the sole declared tool. Once you declare another tool, route its calls at this point instead of skipping them.